**Q: Terraform for Claude workspaces: does it exist, and is it first-party?**

It exists, and Anthropic provides it. The provider's name is `anthropics/anthropic`. It manages Claude Platform resources as code, with workspaces and agents among the resources it handles. The approach is declarative: you describe the resources you want in Terraform configuration rather than writing a sequence of calls to create them. The Terraform provider is its own category of official Anthropic tooling, alongside the `ant` CLI, the client SDKs, and the libraries and integrations, and it is the one whose purpose is declarative management of Claude Platform resources.